**What wrote `autoUpdate` into my Claude Code settings file?**

An `autoUpdate` value can appear in two places after you switch a plugin marketplace's automatic updates from inside Claude Code. One is the marketplace's entry in `known_marketplaces.json`. The other is its `extraKnownMarketplaces` entry, which receives the value in the case where the marketplace is declared in user, project, or local settings. Both writes come from the same control: the auto-update toggle that you reach by running `/plugin` and opening **Marketplaces**.